**The `Mcp-Method` header**

`Mcp-Method` is an HTTP header defined by SEP-2243, the Model Context Protocol (MCP) proposal created on 2026-02-04. Its value is mirrored from the `method` field of the JSON-RPC request body. On the Streamable HTTP transport, POST requests must include it for all requests and all notifications. A body whose method is `tools/call`, for example, is accompanied by:

```http
Mcp-Method: tools/call
```

SEP-2243 is a Final historical record, and the current MCP specification holds the authoritative requirements.